An event-photography marketplace captions images through Anthropic's Go SDK. Now its platform engineer has two more tasks: run an agent on Anthropic's infrastructure, and automate some administrative work. She has started drafting a separate hand-written HTTP client, assuming that the SDK only sends messages.

That assumption is too narrow. Anthropic's client SDKs are general-purpose Messages API clients, and they also cover Claude Managed Agents, which runs agents in Anthropic's managed infrastructure, along with most of the Admin API. She can keep the Go package already in the project, `github.com/anthropics/anthropic-sdk-go/v2`, for the agent work. The administrative task needs one check first. Admin API coverage in the client SDKs is "most," which is short of complete, so she confirms that the specific Admin API operation she needs is available in the Go SDK before she discards her draft client.